A math homework helper lets the Claude API shorten long sessions automatically once input tokens hit a set trigger. To keep the current problem verbatim, the app pauses after the summary is written and puts the last few turns back, thinking blocks included. It runs on a Claude model with preserved thinking.

This setup is compaction at a token threshold, a beta feature, and on models with preserved thinking the reinserted turns don't keep their thinking. The developer has two ways to handle those blocks. She can strip the thinking from the turns before reinserting them, or she can let the API drop it with this setting:

```
prefix_mismatch_behavior: "drop_block"
```

Either way, the thinking in the reinserted turns is gone. If the helper must retain both recent turns and their thinking, compaction on demand, also in beta, supports that under certain conditions.